Oluwaseun is a technical writer asked to set house rules for the guidance files his team writes for Claude Code. The drafts mix "I can help you" with "you should", and some never load when a colleague needs them.

He can borrow the standards that all skills in the plugin-dev plugin follow:

- Descriptions are written in the third person: "This skill should be used when..."
- Strong trigger phrases are included for reliable loading.
- The imperative/infinitive form is used throughout.
- Content is based on official Claude Code documentation.
- The approach is security-first, with best practices.

Trigger phrases address the loading problem. They are specific requests tied to a skill, such as "create a slash command" or "command frontmatter" for plugin-dev's command-development skill. The third-person and imperative rules settle his question about voice.